Field selection, unquoting and the result cap can all seem broken when an Anthropic CLI (`ant`) list runs at a terminal with no `--format`. The cause is the view that opens in that case for list and retrieve commands, and for `stream` before `ant` 2.17.0. It is the interactive TUI named `explore`, and on lists and streams it applies none of `--transform`, `-r` or `--max-items`. For a list, the fix is `--format json`.

```sh
ant beta:sessions:events list --session-id session_01... --max-items 20 --format json
```